**Incident review (illustrative): a tool ran although the call had been denied**

*Setup.* A team adapted Anthropic's Python reference tool loop for Claude Managed Agents (beta; Python 3.11+, `anthropic` 2.19.0+). Their custom tool `restart_service` needed approval, and two clients could give it. To save a step, they merged approval and execution: once their user said yes, the code sent the confirmation and called the tool at once.

*What happened.* The other client's `deny` had been processed first. The merged code acted on its own prompt and restarted the service.

*What the reference loop does instead.* Its approval task sends one event and stops:

```python
async def confirm(call) -> None:
    approved = await approved_by_user(call.name, call.input)
    await send(
        {
            "type": "user.tool_confirmation",
            "tool_use_id": call.id,
            "result": "allow" if approved else "deny",
        }
    )
```

Execution is a separate task that begins only after an `allow` with `processed_at` set comes back in the session's events. A confirmation without `processed_at` is merely queued, the server may still discard it, and the loop skips it. Processed decisions are stored with `states.setdefault(event.tool_use_id, event.result)`, so the earlier `deny` would have held. Only a tool result overrides a stored decision, by writing `"closed"`.

*Second finding.* The team had also made "run" the default branch. In the reference loop, a call with nothing recorded takes its state from the tool-use event, through `states.get(call.id, call.evaluated_permission)`. A custom call whose state is none of `ask`, `allow`, `deny` or `"closed"` raises `RuntimeError` and is not executed.

*Remaining risk.* The first processed confirmation counts whoever sent it. A script that can use an API key, a Claude API access token or a self-hosted worker's cloud credentials can approve its own call, so keep those out of its reach. Where that is impossible, record the user's answer before sending it and run an `ask` call only if that record allows it.